**The Rate limits page: one part bypasses IAM, one part does not**

**Rate limits** is a Claude Console page on Claude Platform on AWS where viewing the limits bypasses IAM action checks while **Request higher limits** stays under them. Three requirements apply to the request path:

- `ListAccountRateLimitIncreaseRequests` authorizes seeing the button.
- `CreateAccountRateLimitIncreaseRequest` authorizes sending the request.
- The Claude Console role must be Admin for the button.